**The request ID as a debugging tool for Resumable Messages**

A request ID identifies an API request, and it is the item to send to support when a response to a Resumable Messages request is unexpected. Resumable Messages is a Claude Platform beta, enabled with the header `resumption-2026-10-08`, for resuming a turn. Known failures have fixes of their own. For example, a 400 error carries a code such as `resumption_token_invalid` in `error.details.error_code`, and that code is fixed by sending the token unchanged. For a response that simply looks wrong, the debugging step is to report it along with its request ID.